# `enduserAttribution` renamed to `endUserAttribution`

`enduserAttribution`, with a lowercase u, is the deprecated spelling of the Claude Desktop configuration key for end-user attribution. Claude Desktop v1.40609.0 (2026-08-27) replaced it with `endUserAttribution`, which has a capital U. The old spelling was accepted until October 7, 2026, 12:00 PM Pacific Time. After the cut-off the key reads `false` and end-user attribution stays off.